**Q: Code Modernization plugin: what's the order of commands, and must I run them all in one go?**

The Claude Code plugin lays out this path:

- Step 0: `modernize` records what you want.
- Step 1: `modernize-preflight` checks the environment.
- Step 2: `modernize-assess` sizes up the system.
- Step 3: `modernize-map` shows the structure.
- Step 4: `modernize-extract-rules` pulls out the business rules.
- Step 4b: `modernize-review` has a person confirm or correct rules that look wrong.
- Step 5: `modernize-brief` produces the phased plan.
- Step 6: `uplift`, `transform` or `reimagine` does the build.
- Step 7: `modernize-verify` produces the proof.
- Step 8: `modernize-harden` scans the legacy system for security problems.

You do not have to run them in one go. Each step stands alone, so you can stop and review after any of them.